**Q: Our LLM gateway uses its own alias for a model, and Claude Code keeps printing `[claude-code:unrecognized_model]`. Can I make that line go away?**

You can. Add an entry to the `modelOverrides` setting in your Claude Code settings file and put the gateway alias in as the value. `modelOverrides` maps an Anthropic model ID (the key) to the string that Claude Code sends to the provider (the value). If your gateway calls Opus 4.7 `my-gateway-opus`, write:

```json
{
  "modelOverrides": {
    "claude-opus-4-7": "my-gateway-opus"
  }
}
```

Mind the direction. The alias belongs on the right-hand side, since keys must be Anthropic model IDs and unknown keys are ignored.